When an AI pilot reaches week 12 without showing results, adding more time is probably the wrong fix. What likely needs adjusting is the approach or the use case, while the timeline should stay as it is. Anthropic gives this advice, together with a warning against letting pilots run on indefinitely, in its Enterprise AI Transformation Guide.